**If I call Claude from my own app through Snowflake, I assume I have to export the data and set up permissions again from scratch. Correct?**

That's mistaken, according to Snowflake's Claude Marketplace listing. Snowflake provides an inference API that customers use to add Claude to their own applications and workflows. When you build this way, the listing says, "Your data stays in Snowflake and your existing access controls apply automatically." In other words, the access controls you have already defined carry over without being rebuilt, and the data is not moved out of Snowflake. The listing presents this option under "Custom AI applications," as a route for teams building their own software, next to the Claude-powered products Snowflake CoCo, Snowflake CoWork and Cortex Agents.